A bucket credential is what a self-hosted Claude Managed Agents server on Docker Compose needs when its Files API file store is a bucket. The file store holds the contents of every file, and the Files API, which is in preview on self-hosted servers, stays off until a store is provided. The operator passes the server a credential that belongs to the bucket instead of letting it use the cloud role of the host machine.